**If I read a channel with inherited values, will the Claude Tag response tell me which connectors and repos Claude can use there?**

It won't. That access comes in Bundles, named sets of access such as connectors and repositories, and a channel read in the Claude Tag API (beta, Claude Enterprise organizations only) returns settings and their sources without Bundles. No endpoint lists the Bundles of a single channel or workspace either. Work from the other direction: call List Bundles, list each Bundle's targets (its attachments to channels and workspaces), and look for your channel or its workspace among them. Even then, targets don't show all of Claude's access, so check claude.ai for the remainder.